**`speed: "fast"` on Claude Opus 5.6**

`speed: "fast"` is the request setting that asks for fast mode. On Claude Opus 5.6, it returns an error if fast mode isn't available for that request. Before switching from Claude Opus 5.5, check the availability of fast mode and update any requests that ask for it.

```text
speed: "fast"
```

Code that carries this setting over from Claude Opus 5.5 without checking can break.